`system_actor` is the `actor.type` that marks an automatic change on an `org_security_control_attestation_updated` activity in the Compliance API Activity Feed. Security posture SIEM (security information and event management) rules that match a `status` of `accepted_risk` or `control_failed` should exclude it:

```sql
AND actor.type != "system_actor"
```

An automatic change, such as an attestation that ended (`lapsed`), keeps the `status` but is not a person's acceptance or attestation.